You have a key ARN from AWS KMS and need to know which site to open. Claude Enterprise customers go to claude.ai, open **Organization settings**, and choose **Data and privacy** (https://claude.ai/admin-settings/data-privacy-controls), where adding the key is permanent. Claude Platform customers use the Claude Console instead and open its Data retention page (https://platform.claude.com/data-controls/retention#encryption-keys). On both pages, the area for customer-managed encryption keys (CMEK) is labeled **Encryption keys**.